A recruiting coordinator keeps a sticky note listing the clicks for posting a job to the company's careers site. The sequence never changes, and he is tired of doing it by hand.

Claude in Chrome, the browser extension, can learn the routine by demonstration, provided he has the classic side panel. That panel is the only place where recording is available, and some Enterprise organizations still have it. Recording suits repetitive browser tasks that follow the same pattern each time. The steps are:

1. Click the record icon in the extension panel.
2. Perform the steps Claude should learn.
3. Stop recording when finished.
4. Save the workflow as a shortcut for future use.

Claude learns to repeat what he did. If his side panel runs as a Claude Cowork session, recording isn't offered and he can't return to the classic panel.